Priya's nightly report on Claude workspace changes crashed while converting a value to a number. The offending record said a member cap had changed, yet the new value was blank, and she suspected corrupt data.

Nothing was corrupt. Her report reads `platform_workspace_updated` activities from the Compliance API activity feed (`GET /v1/compliance/activities`). In those activities, the update types that start with `max_` are limits: `max_api_key_age_hours`, `max_api_keys`, `max_members` and `max_oauth_apps`. For these four, an empty value means the workspace has no such limit.

So a `max_members` entry with an empty `current_value` says that the workspace has no member limit after the change. An empty `previous_value` says that there was none before it. Priya's fix is to check for an empty value on any `max_` type before parsing and to print "no limit" in the report, never zero.